When a custom slash command kept in a repo's or an engineer's `.claude/commands/` or `.claude/skills/` folder fails to appear in Claude Code, or a skill or subagent committed to the repo doesn't load, an admin's policy may be the cause. The managed setting `strictPluginOnlyCustomization` produces both effects. Under that policy, the way to share skills and subagents across a team is a plugin published in the marketplace the organization has approved.